While writing a homework helper for math students, Aiko describes each tool's input as a plain JSON Schema object. She then writes a matching TypeScript interface by hand for the function that does the sum, and the two keep drifting apart.

She can drop the hand-written interface by using `betaTool`, a beta helper in the Anthropic TypeScript SDK imported from `@anthropic-ai/sdk/helpers/beta/json-schema`. It takes JSON Schema as `inputSchema` and infers the type of the `input` argument of `run` from that schema, so the schema is the one thing she maintains.

```ts
import { betaTool } from '@anthropic-ai/sdk/helpers/beta/json-schema';

const addTool = betaTool({
  name: 'add',
  inputSchema: {
    type: 'object',
    properties: {
      a: { type: 'number' },
      b: { type: 'number' },
    },
    required: ['a', 'b'],
  },
  description: 'Add two numbers',
  run: (input) => String(input.a + input.b),
});
```